**Q: I'd like Claude to know which filter is active in my MCP app widget, but I assume any update I send ends up as a bubble in the chat, so I've been skipping it. True?**

No, there is a silent option. In `@modelcontextprotocol/ext-apps`, `app.updateModelContext({ content })` updates Claude's context without showing any message. The method that posts a visible message is `app.sendMessage`, and the two serve different purposes. The `build-mcp-app` skill in Anthropic's `mcp-server-dev` plugin recommends `updateModelContext` for state that informs Claude but doesn't warrant a chat bubble, such as what the user is currently viewing:

```js
app.updateModelContext({
  content: [{ type: "text", text: "Currently viewing: orders from last 30 days" }],
});
```

An active filter fits that description.